Two colleagues at a game studio disagree about getting Claude to look over pull requests. Dario, on the engine team, wants to pick the model, word the request himself and decide which events start it. Lena, who manages the web shop, wants reviews to appear without owning another YAML file.

Each has a different fit. Dario should write a Claude Code GitHub Action workflow that installs the `code-review` plugin and runs its skill, `/code-review:code-review`. That workflow uses the same plugin as the review workflow created by quick setup, the `/install-github-app` command in Claude Code, and it leaves the prompt, model and triggers in his hands. Lena should use Code Review, a separate product that reviews pull requests automatically with no workflow file to maintain.